Amara's real-estate tool returns a floor-plan picture and a link to a listing file. When she passes its output back to the model, she flattens everything into one sentence of text because she assumes nothing else is allowed.

The Model Context Protocol (MCP) permits more. In sampling, a `ToolResultContent` block carries a tool's outcome back to the assistant, and its required `content` field is an array of `ContentBlock` values holding the unstructured result. That array can include text, images, audio, resource links and embedded resources.

Its format is the same as `CallToolResult.content`, so Amara can put the floor plan in as an image block and the listing as a resource link, side by side in the array. `ToolResultContent` is deprecated as of protocol version 2026-07-28 (SEP-2577), with at least twelve months remaining in the specification.